**Q: Our services are in several languages. Where on the Anthropic SDK client do I find the organization's rate limits in each one?**

The Rate Limits API, part of the Claude Admin API, sits under the client's organization namespace. In Python, `client.organization.rate_limits` covers the organization, and `client.organization.workspaces.rate_limits` covers its workspaces.

The organization-level accessor in the other SDKs is:

| SDK | Accessor |
|---|---|
| TypeScript | `client.organization.rateLimits` |
| C#, Go | `client.Organization.RateLimits` |
| Java | `client.organization().rateLimits()` |
| PHP | `$client->organization->rateLimits` |
| Rust | `client.organization().rate_limits()` |

Casing and call style differ when you port code: Java and Rust use method calls, C# and Go capitalize each part, and only Python and Rust spell it `rate_limits`.